The browser toolset class is in beta and is available in two Anthropic SDKs: Python and TypeScript. The computer toolset class has the same beta status and is offered in those same two SDKs. The first class runs the browser use tool, for working with webpages, and the second runs the computer use tool, for working on a desktop through screenshots, mouse, and keyboard.